**Q: So our storage permissions are sorted, yay. Next I have to create a workspace, register a key and switch on Enterprise Frontier Safeguards from Claude Platform on AWS. What else goes on my role?**

Eight more actions cover parts 1 and 2 of Enterprise Frontier Safeguards (EFS, beta) setup, which are adding cloud resources and turning EFS on for a workspace. They fall into three groups:

- Console: `AssumeConsole`
- Workspaces: `CreateWorkspace`, `ListWorkspaces`, `GetWorkspace`, `UpdateWorkspace`
- Keys: `RegisterKey`, `ListKeys`, `GetKey`

All eight appear on the "IAM actions for Claude Platform on AWS" page. The key actions aren't enough to attach a customer-managed key, your own encryption key in AWS KMS: that step also requires the KMS permissions for that key. Attaching one is optional and permanent.